After moving her ecology lab onto the research discount midway through a prepaid year, Mei checks the department card statement expecting money back for the remaining months. Nothing has appeared, and the finance office is asking where the refund is.

No refund to the card is coming. When Claude Team plan for scientists pricing is applied partway through an annually billed Claude Team term, the unused portion of that prepaid term turns into a credit on the workspace's billing account. It is an account credit, so it stays inside the workspace's billing and is not returned to the original payment method. Mei can tell the finance office that the value is held as credit and will be applied automatically to the lab's future monthly invoices, since the plan now bills monthly at the discounted rate, until the credit is used up.